A developer who moves a Model Context Protocol (MCP) service from STDIO to HTTP, or the reverse, should not need to rework the application's behavior in any significant way. Likewise, a proxy that bridges the two transports is easier to get right when both behave alike. Keeping MCP stateless on both transports serves these goals and avoids the feature gaps, confusion and incompatibility that diverging implementations would bring. The argument appears in SEP-2575, "Make MCP Stateless", created 2025-06-18 and now Final, which documents the accepted design while the current specification remains authoritative.